Claude Opus 5.6 serves as the default Claude model and is the current Opus. Thinking is always on, and effort defaults to `medium`. The context window is 1M tokens and max output is 128K. Pricing matches Claude Opus 5.5: $4 input and $20 output per million tokens (MTok), with cache reads at $0.20. One condition applies to access: 30-day data retention is required, unless Anthropic has authorized the organization to use this model with zero data retention.